**"Also, what's the branch name?" during a pause**

The user asks this while Claude's `wait` is pending and a job is unfinished. Respond now, with the reply to `wait` and any late tool output ahead of the user's words, which close the message. Since work remains running, Anthropic recommends appending a space plus this text to the reply's `content`:

```text
If a message from the user follows that you have not answered and it needs a tool call, make that call now. Otherwise write your reply in a response with no call, even if you can only say that the work is still running. Do not call wait in that response.
```

That is how a held wait call is released with Claude API async tools on a supporting model.